Kepler built deterministic execution environments that Claude can invoke for every operation that needs to be provably correct, such as computing a ratio or resolving a fiscal period. The company also developed a proprietary ontology, which maps financial concepts to precise definitions and formulas and can be customized on a per-use basis. Security and access control restrictions are enforced at every step in Kepler's system, and they govern which data sources each user can pull from.